**The "Couldn't confirm model with the API" error in Claude Code**

```text
Couldn't confirm model "claude-sonnet-5" with the API, so the model was not changed. Try again, or run /model to see available models.
```

This error follows a model switch made through the Agent SDK `setModel()` method or an app that runs the Claude Code CLI, such as the Desktop app. The request confirming the model ID with your API endpoint got no answer within 15 seconds, so the session keeps its current model. Switch to the model again. If the switch keeps failing, check that Claude Code can reach your API endpoint.